The use-case-triage skill, in the ai-governance-legal plugin of Anthropic's claude-for-legal repository, sets a rule for a proposed AI use case that falls under more than one jurisdiction. In its words: "A use case that crosses jurisdictions gets the strictest applicable treatment, not the most convenient one." The rule follows the step in which Claude checks the use case against every regime in the practice profile's `## Regulatory footprint` and flags conflicts.